**Q: When someone posts an Observation with a missing or bad status, what should my error response look like?**

Anthropic's `fhir-developer-skill` (anthropics/healthcare repository) shows the pattern for `POST /Observation` in both Python/FastAPI and TypeScript/Express. The endpoint returns status 422 with content type `application/fhir+json` and an OperationOutcome body, whose `issue` list describes the error. The Python version builds it with a helper:

```python
def operation_outcome(severity: str, code: str, diagnostics: str):
    return {
        "resourceType": "OperationOutcome",
        "issue": [{"severity": severity, "code": code, "diagnostics": diagnostics}]
    }
```

Both failures use severity "error". A missing `status` gets issue code "required", and a status outside the valid set gets issue code "value":

```python
return JSONResponse(status_code=422, content=operation_outcome(
    "error", "required", "Observation.status is required"
), media_type="application/fhir+json")
```